`claude update` and `claude doctor` are Claude Code commands that can hang for a shared reason. `claude update` stalls after printing `Checking for updates`, while `claude doctor` hangs with no output. The fix for both symptoms is to move the directory that sits at a shell config path, meaning a location meant for a shell's configuration file.